Two engineers at a solar installer disagree about their panel-layout assistant on Claude Opus 4.5. One says the reasoning allowance is the only knob that matters. The other wants to drop it for the setting that governs the entire reply.

Claude Opus 4.5 uses both. The effort parameter, `output_config.effort` on a Messages API request, controls how much work goes into the whole response, including text and tool calls. `budget_tokens` is the token budget for extended thinking. The order is to set the effort level for the task first, then size the thinking budget by how much reasoning depth the task needs. A shading calculation across an odd roof would get a larger budget than a parts list.

This pairing is particular to Claude Opus 4.5, the only extended-thinking-only model with effort support. The model is deprecated on Anthropic-operated platforms.